Adding a non-local redirect URI to a live Sign in with Claude app (beta) has two possible outcomes, and the URI's domain picks between them. When the URI falls under the same proven domain as the homepage or as a redirect URI that's already registered, no review starts. On any other domain, the app goes back to review. Either way, the new URI and the homepage must each be on a proven domain. Organizations that Anthropic invoices are an exception to the review, because their changes need none.